**I want my agent to do things in an outside service as me. Which part of the Console builder deals with that, and what does it ask for?**

Use the MCP servers field. In the Claude Console's visual builder for Claude Managed Agents (beta), this field takes remote MCP servers, and you add each one by its URL. The same field is where you authenticate the agent to take action on your behalf. So the step has two parts: supply the remote server's URL, then authenticate.

MCP tools also appear in a different field, Tools, which extends the agent's capabilities with a pre-built agent toolset and MCP tools. To check the result, start a test session in Console's inline session runner and watch the event stream.